**What extra effort buys: reading a controlled comparison in Claude Code**

In Claude Code, the effort level tells the model how many resources to spend on a prompt. It governs how hard the model works and leaves what the model knows unchanged. A small experiment makes this visible: hold the model and the prompt constant, and vary only the level across three runs at low, default and max.

The task used for this experiment is deliberately boring, which leaves the levels room to differ. Each run receives identical text asking Claude to write a script that converts a CSV file to JSON, to save it in the current folder as `csv_to_json.py`, and to test it on a short file named `sample.csv`. That file has three columns, `name`, `team` and `start_date`, with rows such as `Priya,Payments,2024-03-18`.

Two results are expected together. The token counts should climb from the low run to the max run. All three folders should also end up holding a converter that works. Since each run should meet the request, a pass or fail check does not separate them, and the useful evidence is in the scripts. Open the three copies of `csv_to_json.py` side by side and look at how much each run built. That gap in what got built is what the additional tokens paid for.

The same method scales down to a daily habit. Begin a task at the default level, watch what Claude returns, and move one level at a time in either direction. Repeating the loop shows which level a given task needs, and it supplies the reasons to give a coworker or an admin who asks about the choice.